**Which files about my career should I upload before Claude builds my portfolio?**

I've got ten years of work and don't want to dump all of it in. What does it actually need so the site sounds like me?

**Answer:** Claude needs files that capture your professional story. Start with your resume as a PDF. Add project descriptions, also as a PDF, with 3-5 detailed examples of your best work, so there is no need to include everything from ten years. Then include any other achievements you want highlighted. This background is required context for a site that authentically represents your work. Alongside the career files, upload design inspiration, such as PNG screenshots of portfolios you admire, so Claude also knows the look you want.